**I have a plugin marketplace in a folder on my laptop. I typed `/plugin install` followed by the folder path in Claude Code, and it complained `Marketplace "<name>" not found`. What am I doing wrong?**

The path is in the wrong position. When `/plugin install <path>` produces that message, name the plugin you want in the command and hand over the path through the `--marketplace` option. The shell form of the command looks like this:

```shell
claude plugin install <plugin> --marketplace <source>
```

Put your folder path where `<source>` is. Claude Code recognizes a local path as a marketplace source when it starts with `./`, `../`, `/`, or `~`.